**When a style description doesn't land**

If Claude's drafts still sound wrong after you've described the style you want, rewriting the description again and again is an uphill fix, because a style is hard to put into words. A coffee company in a Claude Academy tutorial hit this problem: Claude's answer to a review about a split bag was friendly but too long for Sam, the roaster whose voice it was meant to have. Four of Sam's posted replies in the prompt solved it. The approach on Claude Platform is to leave the description in place and add example replies.